Tier 4, one of the numbered connector categories in the custom-connector skill of Anthropic's Claude for Manufacturing plugin, has schema drift as its listed failure mode. Schema drift happens when a vendor upgrade changes the underlying table without raising any error. The view then returns either the wrong thing or nothing at all. The skill has Claude state this risk to the customer before handing over a tier 4 connector.